A video production studio runs an agent that kicks off long rendering jobs through a tool. An editor asks it to render a trailer, then remembers a second request: draft the captions too. The developer wants the agent to answer that message and get on with the captions while the render is still going.

Async tools in Claude Managed Agents address this wait. They let the agent keep working, and respond to your messages, while its tool calls run. A slow call therefore doesn't have to hold up the rest of the session.

For the studio, the render becomes a tool call running alongside other activity. The editor's follow-up can get a reply during that time, and the agent can turn to the caption draft before the render finishes.